**Don't extract task details from a run thread's opening message**

It can be tempting to pull a task name out of the first message on a Claude Managed Agents (beta) workflow run thread, but the API makes no promise about that text, and code should avoid parsing it. The message was produced by the workflow, a program authored by the primary thread's agent and executed by the server. It points back to the primary thread through `from_session_thread_id` and has no `from_agent_name` set. This workflow prompt is the thread's first `agent.thread_message_received`.